**Keeping `PATH`, `HOME`, and `ANTHROPIC_API_KEY` when adding a variable in TypeScript**

Inherited variables such as `PATH`, `HOME`, and `ANTHROPIC_API_KEY` don't reach the Claude Code subprocess if a TypeScript Claude Agent SDK program passes an `env` object holding only one new entry. The cause is that TypeScript's `env` is a replacement for the subprocess environment, unlike Python's, which merges over it. To preserve what your process already has, copy it in with a spread of `process.env`.

```typescript
// Drops the inherited variables
const replaced = {
  env: { ANTHROPIC_BASE_URL: "https://gateway.example.com" },
};

// Keeps the inherited variables
const kept = {
  env: { ...process.env, ANTHROPIC_BASE_URL: "https://gateway.example.com" },
};
```